**Timeline: from access check to first use of an S3 bucket in the Claude Console**

Customer-owned storage, a part of the Enterprise Frontier Safeguards (EFS) beta, places a workspace's Sealed Safety Data in a bucket that you own. On Amazon S3, the Claude Console route passes through four stages, and the fourth is the one to treat as permanent.

**Stage 1: confirm access.** Open https://platform.claude.com/settings/programs, the Programs page of the Claude Console. An organization that has EFS sees the program listed with a **Configure** button. This access is a prerequisite for the rest.

**Stage 2: build in your cloud account.** Your cloud organization's policies are updated first, so that select external accounts may have access. The bucket and its encryption key come next, followed by the roles that let Anthropic reach the bucket.

**Stage 3: connect and test.** In the Claude Console, you connect the bucket. The **Connect storage** dialog does two jobs: it hands you the setup file, and it tests your setup. A passing test means that the bucket can be used in a workspace.

**Stage 4: first use.** Selecting the bucket for a workspace and saving counts as first use, and so does creating a workspace with the bucket. If you work through the Admin API, the equivalent moment is the first attach request that succeeds. At that point four things are bound to the Anthropic organization: the bucket, the bucket's name, its key and its roles.

Suppose a company runs two Anthropic organizations, one for research and one for production. If an admin saves the bucket on a research workspace, the company should not plan on the production organization using that bucket, name, key or roles for customer-owned storage. The decision about which organization gets the bucket therefore belongs before stage 4.